A token provider is what a Ruby app passes to the Anthropic client in order to authenticate to Claude in Microsoft Foundry with Microsoft Entra ID. The provider that Anthropic documents for Ruby obtains its tokens from the Azure CLI, so the CLI has to be installed wherever that provider is used. The SDK itself is added with one command:

```bash
bundle add anthropic
```